# Code review: a shell script that adds a User to an RBAC Group

A colleague at a Claude Enterprise organization submitted this draft for the Claude API's Add RBAC Group Member endpoint, a beta organization endpoint that is limited to Claude Enterprise organizations:

```bash
curl https://api.anthropic.com/v1/organizations/rbac_groups/$USER_ID/members \
    -H 'Content-Type: application/json' \
    -d '{"user_id": "rbac_group_012rppKaSVsmTo6NqRDXQXNF"}'
```

**The IDs are swapped.** The path parameter is `rbac_group_id`, which takes the RBAC Group's ID as a string, while the body parameter `user_id` takes the ID of the User to add. The prefixes in Anthropic's sample values make the mistake visible: the sample User ID, `user_01WxYzAbCdEfGhJkMnPqRsTu`, starts with `user_`, and the sample group ID, `rbac_group_012rppKaSVsmTo6NqRDXQXNF`, starts with `rbac_group_`. The draft puts a group ID where a User ID belongs.

**No credential is sent.** Anthropic's example authenticates with the header `Authorization: Bearer $ANTHROPIC_API_KEY`, which passes the API key as a bearer token. The draft has no such header.

**The version header is absent.** This is not a defect, since `anthropic-version` is an optional string header on this endpoint. Anthropic's example does send it, with the value `2026-10-21`, and the revision below follows that example.

The corrected call:

```bash
curl https://api.anthropic.com/v1/organizations/rbac_groups/$RBAC_GROUP_ID/members \
    -H 'Content-Type: application/json' \
    -H 'anthropic-version: 2026-10-21' \
    -H "Authorization: Bearer $ANTHROPIC_API_KEY" \
    -d '{"user_id": "user_01WxYzAbCdEfGhJkMnPqRsTu"}'
```

Note that the `Authorization` header uses double quotes so that the shell expands the variable holding the key.